**Q: I build host applications for MCP. With a deep research tool running as a task, does the protocol tell the model when the report is done?**

Under SEP-1686 it did not; that job belonged to the host application. The Model Context Protocol Tasks proposal, created 2025-10-20, supported polling a tool call's state in a deterministic way, so that the result could be retrieved immediately and deleted from the server. It described the deep research use case as fully supported apart from notifying the model that a result is ready, which it called a host application concern.

A task here is a wrapped request whose state and result can be queried by task ID. SEP-1686 is a historical record of the experimental feature in the `2025-11-25` specification.